On Monday morning, a logistics coordinator named Dele notices that a scheduled Claude Managed Agents deployment has stopped producing shipment summaries. Its status shows as paused, and he wants to know why before contacting anyone.

The Anthropic Terraform provider (public beta) reports the cause in the `anthropic_beta_deployments` data source. Dele can narrow the list with the `status` filter:

```hcl
data "anthropic_beta_deployments" "paused" {
  status = "paused"
}
```

For each deployment returned, `items.paused_reason` says why it is paused. The attribute is non-null exactly when `status` is `paused` and null otherwise. It has two read-only nested attributes, `error` and `manual`. The `error` block leads to the failed run's error, while the documentation lists no attributes under `manual`. Those two blocks are where Dele starts looking.